If an older self-hosted Claude Managed Agents release refuses to start on your database, a workflow run may be the cause. A single run, whether it succeeded or failed, blocks every release older than the feature. The way back is a backup from before that first run, and later changes are lost in the restore. Operators who want to avoid this can stop any first run from occurring by turning off dynamic workflows, the beta feature where agent-written scripts launch many agents.